**Dictation and voice mode in Claude**

Dictation in Claude converts speech to text, so a user can type prompts by speaking. Voice mode is a different feature: a full two-way conversation in which the user speaks to Claude and Claude speaks back. The distinction is whether Claude answers aloud. Voice mode is in beta and is available on all plans in Claude Mobile, Claude Desktop, and the web.